The executive director of a river cleanup charity has just linked her fundraising account to Claude and is looking at an empty message box. She is unsure how formal a request has to be, or whether she needs some special syntax.

Givebutter's listing in the Claude marketplace answers with examples written as ordinary sentences. It suggests asking things like:

- "How much did we raise in our spring appeal?"
- "Who are our top recurring donors this year?"
- "Summarize new donors from last week."

Everyday wording works because the Givebutter app is meant for working with fundraising data conversationally. The first example asks for a campaign total, the second for a ranking of donors, and the third for a summary over a period of time. The director can start with any of them, and Claude retrieves the answer from her live Givebutter data.